In its "Create What's Missing" step, the `start` skill of Anthropic's productivity plugin tells Claude to fill gaps in the current working directory. If `TASKS.md`, the task list, does not exist, Claude creates it with the standard template found in the plugin's task-management skill. If `dashboard.html`, the visual UI, does not exist, Claude copies it into the working directory from this path:

```
${CLAUDE_PLUGIN_ROOT}/skills/dashboard.html
```